Sofia maintains internal platforms at a media company. Three teams have each written their own glue code to connect Claude to the same document store, and she has been asked to learn a standard way to build such connections.

The Claude Academy course "Claude with Google Cloud's Vertex AI" includes a module on the Model Context Protocol (MCP), an open standard. Titled "Model Context Protocol", the module introduces MCP and MCP clients, then moves to defining tools with MCP, the server inspector and implementing a client. Later lessons cover defining resources, accessing resources, defining prompts and using prompts in the client.

Sofia therefore finds lessons on defining tools, resources and prompts alongside lessons on building the client that uses them. An MCP review lesson and a quiz come at the end of the module.